Requests that arrive in clusters with silence between them are the case for a longer-lived Claude API prompt cache entry, because the entry survives the gaps. Count the expected reads first. Assuming a model with reads near 0.1× base input, two requests already favor the 5-minute entry (1.35× versus 2× without caching), while the hour-long entry, whose write costs 2×, wants three or more (2.2× versus 3×). Models with lower read rates shift these figures proportionally. When the traffic supplies enough reads, set `"cache_control": {"type": "ephemeral", "ttl": "1h"}`.